# Four Claude Messages API errors compared: when waiting helps

Errors from the Claude Messages API differ in whether time alone can clear them. These four codes show the range.

| Error code | HTTP status | Role of waiting |
|---|---|---|
| `compaction_unavailable` | 529 | The cause is transient; retry the request |
| `schema_compilation_rate_limit_exceeded` | 429 | Retry after the time in `retry-after` |
| `thread_continue_in_flight` | 400 | Wait, then continue from a different `id` |
| `media_download_failed` | 400 | Trying again is not expected to help |

Compaction summarizes conversation content into a `compaction` block. When it cannot be completed for a transient server reason, the API answers `compaction_unavailable`, and the instruction is simply to retry.

The schema error comes with a stated delay. It means the request's JSON schemas can't be compiled at the moment, usually because the organization has reached its schema compilation limit. The `retry-after` header gives the time to wait.

With `thread_continue_in_flight`, waiting is one of two options. A Thread is continued by naming an earlier response in `previous_message_id`, and this error says another request is still continuing from the same one. The caller can let that request complete and continue from its response `id`. The alternative is to replay the full conversation with `thread: {"type": "create"}`.

A failed download calls for an edit. The code `media_download_failed` reports that images or documents could not be fetched from their URLs. Each block listed in `paths` needs its URL fixed, its content sent another way, or removal, and the retry comes after that.